The OpenShell gateway's client certificate is a powerful credential in Anthropic's openshell-policy quickstart: its holder can manage every sandbox and approve any rule. The dispatcher, the reviewer and the collector all use it. With gateway TLS on, OpenShell's Docker driver hands the same certificate to each sandbox's supervisor container, which the agent's container cannot read.